**A stolen token versus a token inside the sandbox**

Two situations look similar but differ. In the first, an outsider obtains your API key or your Workload Identity Federation access token and calls a covered Claude Managed Agents (beta) endpoint from an unlisted address. That request is refused when IP allowlisting (beta, first-party Claude API only for Managed Agents) is on. In the second, the agent itself holds a Claude API key or Claude API access token, and the allowlist is no safeguard. Give the agent neither credential, and do not place one in a vault for it.